Opposing counsel phoned Dev, a civil rights clinic student, about his client's case. He wonders how to label the top of the record, since the caller was not the client.

The entry template for the `client-comms/` log in Anthropic's legal-clinic plugin (Claude for Law School Clinics) opens like this:

```markdown
## [YYYY-MM-DD HH:MM] — [in / out] — [medium]

**Who (student):** [name]
**Who (client side):** [client name, or third-party if call from opposing counsel/etc]
**Duration / length:** [10 min call | 3-paragraph email | 2-page letter]
```

The heading carries the date and time, the direction of the contact, and the medium. Three fields follow: the student, the client-side person, and how long the contact was. Because the client-side field accepts a third party, Dev marks the call as in, gives the medium as phone, names opposing counsel there, and records the call's length.